A team building on Claude Platform on AWS or on Claude Models on Google Cloud (Anthropic managed) has a stable way to let Claude read URLs, and so does a team on the Claude API or Microsoft Foundry. Two conditions narrow this. Azure-hosted Foundry deployments are held to `web_fetch_20250910`, the basic version, and Claude Mythos Preview has the capability on the Claude API and Microsoft Foundry. The feature with this availability is the web fetch tool.